**What the commerce-agents reference will not do by itself**

No charge results from calling `checkout` in the anthropics/commerce-agents reference, and no merchant write takes effect unless it passes through host approval. Writes also face a provenance gate and a cap, both enforced in code. Content that comes from third parties is handled as fenced data. These four points appear together as a single entry among the design rules in the repository's CLAUDE.md.